Which agent runs, where it runs and what starts it are three things a Claude Managed Agents (beta) scheduled deployment cannot be created without. The agent and its environment are identified just as they are for `sessions.create`, through `agent` and `environment_id`. The start of each cron-fired run comes from `initial_events`, and an empty list does not qualify: one `user.define_outcome` or one `user.message` is the minimum. In the Python SDK, a complete call looks like this:

```python
deployment = client.beta.deployments.create(
    name="Hourly monitor",
    agent=agent.id,
    environment_id=environment.id,
    async_tools={"type": "enabled"},
    initial_events=[
        {
            "type": "user.message",
            "content": [{"type": "text", "text": "Run the hourly monitor."}],
        },
    ],
    schedule={"type": "cron", "expression": "0 * * * *", "timezone": "America/New_York"},
)
```